The backend lead at a parking-payments company worries that engineers' coding sessions with Claude Code will blend into the usage numbers of the customer-facing dispute assistant. Her draft plan is to create a separate workspace by hand and distribute keys for it.

Claude Platform already does this. The first time a member of the organization signs in to Claude Code with their Claude Console account, Anthropic automatically creates the Claude Code workspace and adds that member. Later members who sign in are added the same way.

This workspace keeps Claude Code's API keys, usage and rate limits apart from the organization's other workloads. Claude Code mints a per-user key there at sign-in, and keys cannot be created in it manually from the Console. Its usage is rate-limited separately, and admins can cap its share of the organization's limits under Rate limits in the Claude Console.